Inês looks after Claude accounts at a design agency and wants to see whose last activity was longest ago. She tried sorting a single day's results by most recent use, which is not a supported combination.

On the Claude API's List User Activity endpoint (`GET /v1/organizations/analytics/users`, beta, Claude Enterprise plan, `read:analytics` key), `order_by=last_activity_date` can be used only with `starting_date`, which requests a date range:

```http
GET /v1/organizations/analytics/users?starting_date=2026-03-01&order_by=last_activity_date&order=asc
```

Two more sorting limits apply. The `chat_cowork_unified_metrics` sort values work only where Chat and Cowork unified is available. And if Inês narrows results to one claude.ai project with a `project_id` filter, the only metrics she can sort by are `chat_metrics.message_count`, `chat_cowork_unified_metrics.chat.message_count` and `last_activity_date`.